**How to start a WSL session in Claude Code Desktop**

These steps run a Claude Code Desktop session inside a WSL 2 Linux distribution on Windows.

**Before you begin.** Confirm that you have Windows 10 or 11 with WSL 2, because WSL 1 won't work. You also need one or more installed distributions, such as Ubuntu, with `git` installed inside the one you plan to use.

**Step 1: Start a new session in the Code tab.**

**Step 2: Choose a distribution.** The route depends on where the prompt box sits in your window.

- If the prompt box is in the middle of the window, open the **Runs on** menu, which is the second control under the box. Go into its **Other machines** submenu and select a distribution. When **Runs on** is hidden, open the folder menu, the first control under the box, and look in **Environments > Other machines**.
- If the prompt box is anywhere else, open the environment selector. It sits under the box, or above the box in the earlier layout. Your installed WSL 2 distributions are listed under **WSL**.

**Step 3: Choose a project folder.** A WSL session begins in the distribution's home directory. Use the folder picker to move to your project. The picker browses inside the distribution, so you see Linux paths in this form:

```
/home/you/project
```

**What to expect the first time.** The first session in any given distribution takes a little longer to start while Claude sets up inside it.